`client.beta.environments.work.stop()` is how the Python, TypeScript and Ruby SDKs name the call that stops a work item in self-hosted Claude Managed Agents (beta). It maps to `POST /v1/environments/{environment_id}/work/{work_id}/stop` and asks the worker handling a session to shut that session down. The other clients spell the same operation differently:

| Client | Stop call |
| --- | --- |
| Go, C# | `client.Beta.Environments.Work.Stop()` |
| Java, Rust | `client.beta().environments().work().stop()` |
| PHP | `$client->beta->environments->work->stop()` |
| `ant` CLI | `ant beta:environments:work stop` |